Estimating a sprint, the lead of a grant-writing tool pencils in half a day for renewing customers' Claude credentials, since Anthropic provides sample code. The full refresh sample for Linked billing, part of the Claude Platform OAuth beta, handles much of the failure logic, but the estimate needs these items:

* **A shared lock.** The sample locks per customer, and that lock doesn't reach other replicas.
* **Waiting and resending** after a `429` or a `503` refusal, which the sample reports as an error.
* **Pausing other customers' refreshes** on every replica after a lost refresh.
* **Storage functions** for the team's own secret store. In Python they are stubs:

```python
def load_tokens(connection_id: str) -> ConnectionTokens:
    raise NotImplementedError("Read the tokens from your secret store.")

def save_tokens(connection_id: str, tokens: ConnectionTokens) -> None:
    raise NotImplementedError("Write the tokens to your secret store.")
```

`ConnectionTokens` is the sample's record of one customer's tokens and expiry times.